# Walkthrough: the life of one CMEK registration

A customer-managed encryption key (CMEK) registration on Claude Platform on AWS records that an AWS KMS key ARN is registered with your organization. Each stage below requires an IAM action in the `aws-external-anthropic` namespace. The key actions (`RegisterKey`, `ListKeys`, `GetKey`, `UpdateKey` and `DisableKey`) are account-scoped and are granted with `Resource: "*"`.

**Stage 1: registered.** A principal with `RegisterKey` calls `POST /v1/organizations/external_keys`. The call adds a record, and it does not create a key in AWS KMS.

**Stage 2: inspected.** `ListKeys` permits `GET /v1/organizations/external_keys`. To read this one registration, a principal with `GetKey` calls `GET /v1/organizations/external_keys/{id}`, where `{id}` is the KMS key ARN in URL-encoded form.

**Stage 3: attached.** Here the key actions step aside, because attaching a registered key is a workspace operation. A new workspace needs `CreateWorkspace` (`POST /v1/organizations/workspaces`), and an existing one needs `UpdateWorkspace` (`POST /v1/organizations/workspaces/{id}`). The principal doing the attaching must additionally have three permissions on the key:

```text
kms:DescribeKey
kms:Encrypt
kms:Decrypt
```

**Stage 4: edited.** `UpdateKey` authorizes `POST /v1/organizations/external_keys/{id}`. The update applies to the registration and leaves the KMS key unchanged.

**Stage 5: removed.** `DisableKey` authorizes `DELETE /v1/organizations/external_keys/{id}`. As long as a workspace still uses the key, the request is rejected. When it succeeds, the registration is gone, and despite the action's name the key in AWS KMS is not disabled.